Payroll-prep, a skill in Anthropic's Small Business plugin, includes pay setup checks that look at how people are paid and who is on the run. It flags any rate change since the last run, up or down, showing both rates and the effective date. It also flags a classification change (hourly to salary, or employee to contractor), a new person with no hire record, a person on the last run who is missing from this one, and a salaried person whose logged hours suggest an unpaid partial week.